**Q: I found a remote MCP server someone posted online for an app I use. Since Claude lets me add it, Anthropic must have checked it, so it's safe?**

That assumption is wrong. Custom connectors let you connect Claude to services that Anthropic hasn't verified. A remote MCP (Model Context Protocol) server is an internet-hosted intermediary that sits between Claude and the external application, and connecting gives Claude the ability to access and potentially modify data in that service based on your permissions. Connect Claude only to servers built and hosted by organizations and applications you trust. Find out who built this server and who hosts it. If you can't identify them, or you don't trust them, don't add it.